A tax-prep tool uploads PDF forms and asks Claude where each field sits. Its developer already blocks silent shrinking of photos with `"transformations": { "oversized_image": "error" }` and wants to attach the same line to PDFs.

The Messages API `document` block does not accept `transformations`. PDF pages are rasterized, meaning turned into pixel images, on the server at dimensions the developer doesn't control. An image block nested within a document's content is different: it takes the field just as a standalone image block does. For field positions on PDF forms, he should rasterize the pages himself, resize them to fit the model's limits, and send each as an image block:

```json
{
  "type": "image",
  "source": { "type": "base64", "media_type": "image/png", "data": "..." },
  "transformations": { "oversized_image": "error" }
}
```